Sometimes Claude Code runs inside another app that holds the AWS or Google Cloud credential on its behalf. If that credential fails, refreshing it yourself is not the fix, and your two options are to try again or to ask your administrator. You can recognize this case from the action hint: the `AWS credentials expired or invalid`, `AWS authentication failed` or `Google Cloud credentials expired or invalid` message says that credentials are managed by this environment, and the other recovery steps for that error should then be skipped.